A hobby publisher has an app in which Claude answers rules questions about its board games. The developer has no view on most testing choices but holds one firm opinion: sample questions should come from the player forum.

The `/claude-api build-eval` interview, which builds a runnable eval (inputs, a runner and a grader), suits that mix. Decisions such as grader type, where inputs come from, what "good" means and which guardrails matter arrive as multiple-choice questions through the `AskUserQuestion` tool. The suggested option is listed first and labelled "(Recommended)". She can accept the defaults in seconds and override only the input-source question, typing her forum answer into the automatic free-text option if it isn't listed. Two exceptions apply. The inputs and the grading method still need her explicit approval in prose, and where `AskUserQuestion` isn't available (headless runs), questions come one short question at a time.